To get through a long refactor, Declan put his Claude Code session in `bypassPermissions` mode and left it there. When he finished, he typed `/ship`. Claude did not go on to follow his pull request.

The session setting is the cause. A watch is Claude's continuing work on a pull request, begun after `/ship`'s review or by typing `/steward`, and `bypassPermissions` mode keeps it from starting.

Declan has to switch to another permission mode, and plan mode is not an acceptable choice here. After switching, he types `/steward` to start the watch with no second review. He would use `/ship` if Claude's message said to run `/ship` again, or if his branch on GitHub still had no pull request. Either way, he repeats any base branch he named.